**Rolled out web fetch today and the system prompt got reprocessed**

*Not one character of the system prompt changed. All we did was add the web fetch tool to our Claude API requests. Would rolling back undo the damage for free?*

What you saw is expected. Enabling web fetch on requests that previously lacked it invalidates the system and messages levels of the prompt cache, even though your system text is identical. A rollback is a toggle too: removing web fetch from requests that had it invalidates those same two levels. On models with preserved thinking, be careful with ongoing conversations, because editing the tools invalidates the thinking blocks after the edit, and sending those blocks back can return a 400 error.